**Daily renewal job: scheduler, user and alert**

The daily renewal job of a Claude Enterprise MCP tunnel on Docker Compose runs the setup component's `renew-cert` command to keep the proxy's server certificate current.

```bash
cd /path/to/mcp-tunnel && docker compose run --rm -T setup renew-cert --output=dir:/data --renew-before=720h
```

Three points govern it. A scheduler such as cron runs it every day. The account that runs it has access to Docker. A failed run raises an alert. The job is omitted only when the install uses your own server certificate.